**New to Claude Managed Agents. Is there a special session type for outcomes that I choose at creation?**

There is no special type, and an outcome is not a field on `sessions.create()`. An outcome, the rubric-graded goal an agent iterates toward, is an event. Create a normal session with the beta API, then send it a `user.define_outcome` event. In Python, once `session` exists:

```python
client.beta.sessions.events.send(
    session_id=session.id,
    events=[
        {
            "type": "user.define_outcome",
            "description": "Write a release checklist in Markdown",
            "rubric": {"type": "text", "content": RUBRIC_MD},
        }
    ],
)
```

`RUBRIC_MD` is your Markdown list of criteria. The same event can also travel in the session's `initial_events` array at creation, where it is still an event rather than a session setting.